**Question: The model quoted text I never wrote**

Strange one. A tester asked our Claude Opus 5.6 bot about its instructions, and it recited a line about how quickly it writes. I left the system prompt out entirely. Which flag disables this?

**Answer:** There isn't one. The API itself adds a short note to the system prompt telling Claude Opus 5.6 its approximate writing speed, and no request parameter turns that off. Omitting your own system prompt makes no difference, because the model gets the note either way. What your tester saw is expected: Claude Opus 5.6 might mention its speed or repeat the note. The model uses the speed to make rough time estimates.